# Design Note: Influence Without Appointment Power in MCP Governance

The charter of the Governance Working Group (WG) in the Model Context Protocol (MCP) project separates shaping a process from deciding its outcomes. The handling of people and roles shows this separation most clearly.

**Advancement.** MCP has a contributor ladder, a set of tiers through which contributors advance. The Governance WG stewards the practice of moving across those tiers and coordinates that work with SEP-2148. It also encourages mentorship, with a condition: under charter v0.1, mentorship is promoted as a culture, and no formal pairings program is part of it. A newcomer should therefore not expect the group to assign a mentor through a program.

**Selection.** Choosing maintainers rests with other roles. Lead Maintainers appoint Core Maintainers, and Core Maintainers approve Maintainers. The Governance WG is free to recommend improvements to how selection and succession work, but it does not pick people.

**Structural change.** Stewarding the ladder does not let the WG restructure it alone. Structural changes to the contributor ladder require Core Maintainer approval. The same approval requirement applies to material governance changes and to revisions of Code of Conduct content.

**Future direction.** The charter names two aspirations that would widen the group's part. One is to evolve over time into a standing consultation forum for contested governance decisions. The other, on a longer horizon, is to support representative community participation in the broader MCP organization. Both describe where the group hopes to go, and it does not perform either role at present. A contributor who disagrees with a governance decision today should not treat the WG as an established forum for contested decisions.